**Timeline: the rollout of structured outputs on the Claude Developer Platform**

Structured outputs is a feature of the Claude Developer Platform. According to Anthropic, it ensures that API responses always match the JSON schemas or tool definitions that the developer specifies. Anthropic reported its availability in three dated steps, from public beta to general availability.

**November 14, 2025: public beta.** Anthropic announced the feature in a post titled "Structured outputs on the Claude Developer Platform". Two models were covered at launch, Claude Sonnet 4.5 and Claude Opus 4.1. Support for Claude Haiku 4.5 was described as coming soon.

**December 4, 2025: Claude Haiku 4.5 added.** An update to the post said that structured outputs had become available on Claude Haiku 4.5. The update named two routes of support, natively on the Claude Developer Platform and in Microsoft Foundry.

**February 4, 2026: general availability.** A second update said that structured outputs had become generally available (GA) for Claude Sonnet 4.5, Claude Opus 4.5 and Claude Haiku 4.5. GA applied natively on the Claude Developer Platform and in Amazon Bedrock, and it added support for more complex schemas.

Two details are easy to confuse across these dates. The Opus model named in the November beta was Opus 4.1, while the Opus model named in the February GA update was Opus 4.5. The outside platform named also differs: Microsoft Foundry appears in the December update about Haiku 4.5, and Amazon Bedrock appears in the February update about GA.